`workflows.predefined_agents` lists the workers for dynamic workflow runs, which a Claude Managed Agents coordinator (beta, type `multiagent_20261001`) starts for work with many pieces. It is configured separately from the `subagents` roster. To keep runs on cheaper or narrowly tooled agents, list them here and disable inline agents, the ones the coordinator defines itself, under `workflows` as well as under `subagents`. This Python fragment makes runs use the reviewer agent:

```python
"workflows": {
    "type": "enabled",
    "predefined_agents": [reviewer.id],
    "inline_agents": {"type": "disabled"},
},
```